A pull request for an engineer to review is the form in which a fix gets proposed after an agent has ranked the likely causes of wrong-looking fills, latencies or P&L. The agent works with read-only access throughout its evidence gathering. This final step belongs to the use case of investigating execution problems in "The AI Investment Firm", a guide by Anthropic.